The verification script in the Bio-Research plugin's scvi-tools environment reference imports scvi, torch and scanpy and prints the `__version__` of each. It then reports whether PyTorch sees a GPU through `torch.cuda.is_available()`. Only when that returns true does it print the name and total memory of device 0.

```python
import scvi
import torch
import scanpy as sc

print(f"scvi-tools version: {scvi.__version__}")
print(f"scanpy version: {sc.__version__}")
print(f"PyTorch version: {torch.__version__}")
print(f"GPU available: {torch.cuda.is_available()}")

if torch.cuda.is_available():
    print(f"GPU device: {torch.cuda.get_device_name(0)}")
    print(f"GPU memory: {torch.cuda.get_device_properties(0).total_memory / 1e9:.1f} GB")
```